No special password or key may be needed to unpack, read or copy the source code and installation details that accompany GPL-covered object code. The format used for them also has to be publicly documented, and an implementation of it has to be available to the public in source code form. These conditions apply to Corresponding Source and Installation Information delivered under section 6, "Conveying Non-Source Forms", of the GNU General Public License v3.0, whose text appears for FFmpeg 7.0.2 in the THIRD_PARTY_NOTICES.md file of the anthropics/skills GitHub repository.